`anthropic-ai/sdk` is the Packagist name of the Anthropic PHP SDK, and it is installed alongside Guzzle in one Composer command. `Anthropic\Client` is the client class, while `Anthropic\Messages\Model` holds the constant for Claude Opus 5.6. `$client->messages->create` makes the Messages API request on Claude Platform, and `$message->content` has the reply.

```bash
composer require "anthropic-ai/sdk" "guzzlehttp/guzzle:^7"
```

```php
<?php

require 'vendor/autoload.php';

use Anthropic\Client;
use Anthropic\Messages\Model;

$client = new Client();
$message = $client->messages->create(
    model: Model::CLAUDE_OPUS_5_6,
    maxTokens: 1024,
    messages: [['role' => 'user', 'content' => 'Hello, Claude']],
);
print_r($message->content);
```